A three-way lookup sits in a newsroom's research tool: platform, API and model, with a yes or no in each cell for "can reuse stored documents." Adding `claude-sonnet-5-5` or `claude-haiku-5-5` means filling in another slice by hand, and the developer suspects that one dimension is unnecessary.

The model dimension is the one to drop. Support for the Files API, which stores an upload under a reusable `file_id`, varies by platform and API. Every supported combination covers all models. The Messages API and Managed Agents are both Available on the Claude API, Claude Platform on AWS and Claude Models on Google Cloud (Anthropic managed). The only gap is Microsoft Foundry (hosted on Anthropic), which has the Messages API but no Managed Agents entry.

File type is a separate check. A `file_id` in a Messages request works on models that support that file type, and images are supported on all current Claude models.